An analyst building a sprint report sees a ticket waiting on code review and is unsure whether it counts as unstarted, underway or finished. The Canopy build plan, which specifies a JIRA-like app in Anthropic's archived `riv2025-long-horizon-coding-agent-demo` repository, separates statuses from the categories that group them.

There are three status categories. To Do means work has not started, In Progress means work is actively being done, and Done means work is complete. There are four default statuses: To Do, In Progress, In Review and Done. Three of them belong to the category of the same name, and In Review belongs to the In Progress category, so the ticket counts as underway.

Categories matter because the plan has reports use them for calculations, treats Done category issues as resolved, and has sprint completion check the Done category.